**Q: My team keeps arguing over whether we're building an "agent" or a "workflow". Is there Anthropic training on the difference, and some way to check that I understood it?**

Try the "Agents and workflows" section of the Claude Academy course "Building with the Claude API". One lesson, "Workflows vs agents", addresses your comparison by name. Before it come an opening lesson called "Agents and workflows", three lessons on workflow types (parallelization, chaining and routing), a lesson on agents and tools, and one on environment inspection. To check yourself, take the Quiz on Agents and Workflows that ends the section. It is listed at 5 minutes and is quiz 7 of 8, with the Final Assessment coming next.